**Answering a Claude Code sandbox question with the mouse**

Clicking a choice and pressing its keys are both valid ways to reply when Claude Code's sandbox asks for permission, provided the session is in fullscreen mode. The click option arrived on December 21, 2026, in version 2.1.354, which listed it among its improvements. The change was described for one kind of prompt in one display mode: sandbox permission prompts in fullscreen.